**Python SDK: is the advisor tool called through `client.messages` or somewhere else?**

*I always use the regular messages method and don't know where the beta flag goes.*

Use the beta namespace, `client.beta.messages.create`, and pass the header value through `betas`. The advisor tool is in beta and lets an executor model (the top-level `model`) consult an advisor model (the `model` in the tool entry). This Python request makes Claude Sonnet 5 the executor and Claude Opus 5.6 the advisor:

```python
client = anthropic.Anthropic()

response = client.beta.messages.create(
    model="claude-sonnet-5",
    max_tokens=16000,
    betas=["advisor-tool-2026-03-01"],
    tools=[
        {
            "type": "advisor_20260301",
            "name": "advisor",
            "model": "claude-opus-5-6",
        }
    ],
    messages=[
        {
            "role": "user",
            "content": "Build a concurrent worker pool in Go with graceful shutdown.",
        }
    ],
)
```

Note that `claude-opus-5-6` returns encrypted advice, readable by the executor but not by your application.